**Getting at the HTTP response in C#**

*`client.Messages.Create` hands me a `Message`. I need the HTTP headers too. Possible without dropping the SDK?*

Insert `WithRawResponse` directly after the client. The Claude C# SDK then returns the HTTP response, whose headers you can read, and `Deserialize()` turns it into the object you normally get:

```csharp
using var response = await client.WithRawResponse.Messages.Create(new MessageCreateParams
{
    Model = "claude-opus-5-6",
    MaxTokens = 1024,
    Messages = [new UserMessageParam { Content = "Hello" }],
});

Message message = await response.Deserialize();
Console.WriteLine(message.ID);
```

Mind the order: it is `client.WithRawResponse.Messages.Create`. One call gives you both things, with headers available via `response.TryGetHeaderValues` and the parsed `Message` via the awaited `Deserialize()`.